A mixed fleet of macOS and Windows devices that gets Google access tokens from a helper script needs a separate place for the Windows path, and that place is the **Helper script (Windows)** field. A fleet that uses a distributed credentials file needs that file's path present on every device. One that relies on gcloud sign-in needs **GCP credentials file path** left blank. These rules apply to the fields that accompany **Credential kind** when an admin configures Claude Models on Google Cloud (Anthropic managed) for Claude Desktop on 3P in the Enterprise Admin Console.